**`work.id` is not the session ID**

*I've been treating `work.id` as the session ID in my Claude Managed Agents self-hosted worker. Is that right? I'm also about to port the code to Go.*

It isn't. On a work item claimed from the self-hosted queue, `work.id` identifies the work item, and the session ID sits one level down at `work.data.id`. The work secret, a per-session credential that lets the worker mount the session's memory stores, is `work.secret`. Go exposes the same data under capitalized names:

| Value | Python | Go |
|---|---|---|
| Work ID | `work.id` | `item.ID` |
| Session ID | `work.data.id` | `item.Data.ID` |
| Work secret | `work.secret` | `item.Secret` |

In Go, the environment ID is on the item too, at `item.EnvironmentID`. Never log the secret.